**What "adds no cost" does and does not mean**

Some ways of shortening the wait in a Claude API application leave the bill where it was. The latency workflow of the claude-api skill, `/claude-api latency-optimize`, describes such changes as ones that add no cost, and it limits the phrase strictly to dollars. The phrase carries no promise about the answers. Until an eval has confirmed it, no change may be described as free, as safe or as unable to alter responses. An eval here is the project's own test of answer quality.

The standard for success follows from this. A change becomes a win when two conditions are met on the workload in question: quality held according to the eval, and a measurement shows a shorter wait. Caching, streaming and limits must meet that standard like any other change, since workloads differ and a result from one application does not settle the question for another.

Projects without an eval can still collect timings, but the status of the work is lower. Each change remains a proposal, and every timing carries the label "quality not checked".

Reports keep three quantities side by side: seconds, quality and cost. Suppose one option reaches a target wait only by paying more. That result is presented next to what the changes that add no cost deliver on their own, which lets the reader see how much of the improvement the extra spending buys.